**Q: I started a thread with Claude in my own Slack channel and now a coworker has to take it over. Since I opened it, I assume only I can direct it and she has to begin a fresh one?**

No, she can take over the thread as it stands. With Claude Tag, anyone in the channel can steer a session by replying in its thread, so the handoff is a matter of getting her access. Invite her to the channel. If the channel is public, sharing the thread link works too.

From there she continues in the same thread, with no need to re-mention @Claude or start over. It helps to ask Claude for a handoff summary in the thread so that she gets the state of the work in one message.